Priya administers her company's Claude Enterprise organization and has inherited a role with a vague name that a former colleague set up. Her only record of what it allows is an old spreadsheet that nobody trusts.

The Claude API can report this directly. The List RBAC Role Permissions endpoint, which belongs to the beta part of the API reference, lists the permissions that one RBAC (role-based access control) Role grants. Priya sends a GET request and puts the role's ID in the URL as the `rbac_role_id` path parameter:

```
GET /v1/organizations/rbac_roles/{rbac_role_id}/permissions
```

The response lists the permissions granted by that role. One condition decides whether this works: the RBAC Roles API is available to Claude Enterprise organizations only. Priya's organization qualifies, but an administrator of any other kind of organization could not use it.